# What the Zoom Plugin's Users API Reference Covers

Anthropic's knowledge-work-plugins repository on GitHub has a partner-built folder, and one of its entries is the Zoom plugin, a Claude plugin for planning, building and debugging Zoom integrations. Among the plugin's files is `skills/rest-api/references/users.md`, an inventory of the endpoints in the Zoom Users API. The file mirrors the official OpenAPI document on Zoom API Hub, published at https://developers.zoom.us/api-hub/users/methods/endpoints.json, and it gives `https://api.zoom.us/v2` as the base URL that every listed path is relative to.

An *operation* is one HTTP method on one path, and a *path template* is a URL pattern that may contain placeholders such as `{userId}`. Several operations can share a template, so the inventory counts 71 operations across only 41 path templates. The operations are sorted under four *tags*, the labels that group related endpoints. Users is the largest tag with 35 operations, followed by Groups with 21, Contact Groups with 8 and Divisions with 7.

The methods and paths in the file are generated from the `paths` object of the official Zoom API Hub document, and the file is intended for endpoint discovery and inventory. It draws a line between itself and the plugin's `../examples/` folder: the examples show orchestration patterns, and they are not the canonical place to look up path names.

Scopes are one thing the inventory leaves to Zoom. According to the reference, scope names are defined separately for each operation and are frequently granular, so a developer should open the operation's page on API Hub and confirm the exact scopes before implementing a call.